An astronomy club's observing planner has two code paths: `ask()` for ordinary questions and `ask_again()` for questions a Claude model refused. The volunteer maintaining it wants cheaper second attempts and plans to edit only `ask_again()`, reasoning that the discount happens there.

Both functions need the change. The discount is fallback credit, a Messages API feature in which a refusal returns a token and a retry on another model redeems it to avoid paying twice for caching. It is in beta under the name `fallback-credit-2026-07-01`, and that beta has to be sent twice: once on the original request that might be refused, and again on the retry that carries the token.

In the Python SDK, add this argument to the `client.beta.messages.create` call in each function:

```python
betas=["fallback-credit-2026-07-01"]
```

The retry also passes `fallback_credit_token`, read from the refusal's `stop_details`.